# Output formats of the restock skill compared

The restock skill in Anthropic's Small Business plugin produces a reorder plan, and the form of that plan depends on a stored setting. Claude is told to check `Output preference` in the owner's `## Business context` block, following a shared style guide rule kept in `../../shared/artifact-style.md`. Defaulting to a markdown file is ruled out.

| Preference | What is delivered | Conditions |
|---|---|---|
| Visual artifact (default) | HTML page in the house style | Purchase order documents and any import file are working files, not second deliverables |
| Best for skill | The same visual artifact | Chosen because the output is a buy decision, not prose |
| docx | DOCX file | Same content as the visual plan |
| md | Markdown file | Same content as the visual plan |
| notion | Notion page created through the connector | Named destination, never overwriting |
| canva | Canva Doc created through the Canva connector | New design each run, named with the date; tables become lists |

The last two rows depend on a live connection. When Notion or Canva is the preference but is not connected, the instruction is to deliver the visual artifact and to tell the owner that the missing connection is the reason.

The HTML page has a set layout. It opens with a stat tile giving the total committed in dollars. Below that, every SKU (an individual stock item) is a row whose velocity, stockout date and reorder size appear in tabular-nums, and anything already inbound gets a pill.

Dollars are required throughout the skill's reporting. It forbids giving units on their own, because what the owner must decide is how much cash to commit.